**What retry schedule should I use for server errors from the Compliance API?**

For a 500, first look for the `x-should-retry: false` response header. Without it, the failure is transient: retry with exponential backoff, starting at 1 second and doubling up to 60 seconds. With it, the failure is deterministic and shouldn't be retried.

The same backoff applies to 502, 503, 504 and 529 responses, apart from a few 503s. Those are a small set of local session 503s tied to an organization's settings or encryption key, a `deletion_not_run` 503 carrying `x-should-retry: false`, an `organization_data_location_unknown` 503, and a Security posture 503.